**`--control-fd <fd>` in the Anthropic Sandbox Runtime**

`--control-fd <fd>` is an option of the Anthropic Sandbox Runtime's `srt` command that updates the config while the wrapped command runs. It reads from a file descriptor the caller has already opened, one JSON object per line, in the same shape as the settings file. Each line replaces the whole config and is validated against the same schema. `network` and `filesystem` are required, and a key the line leaves out goes back to its default.

```bash
# fd 3 is the read end of a pipe the caller writes lines to
srt --control-fd 3 -- npm test
```